**Our tooling is part Java, part C#. I keep seeing `allowed_hosts` and `injection_location` for environment variable credentials on self-hosted Claude Managed Agents. Are the names identical in our SDKs?**

They differ by language. These are the spellings of the fields that a self-hosted server checks:

| Field | Java, PHP | C#, Go |
|---|---|---|
| `networking` | `networking` | `Networking` |
| `allowed_hosts` | `allowedHosts` | `AllowedHosts` |
| `injection_location` | `injectionLocation` | `InjectionLocation` |

Your Java code therefore uses camelCase for the two-word names, and your C# code capitalizes all three. The server's rules hold in every language: the networking type must be `limited`, each allowed host must be on the server's `egress.allowed_hostnames` list, and the injection location must be present and equal `{"header": true}` in JSON. Breaking a rule returns a `400` error that names the field.